# Design note: deploying a self-hosted browser for the browser toolset

**Scope.** This note covers a browser that we run ourselves behind `browser_toolset_20260801`, the browser toolset of the Anthropic Python SDK. The measures apply before a driver runs against anything but a throwaway profile.

**Threat.** Pages that the model visits steer its actions. A page can try to point the browser at internal services, pull files off the host or trigger consequential actions.

**Isolation.** Every session gets its own container or VM with a fresh profile and no credentials. The only mounts are the upload roots and the download directory, and no filesystem is shared with other tools the model can call. The model loop, the toolset and the API key run outside the container.

**Network.** Egress rules on the browser's container allow only the hosts the task needs. They are the backstop, because request interception in the driver does not see every request. The DevTools port gets separate treatment: an open one is unauthenticated full control of the browser and bypasses both the policies and `confirm`, so only the model loop's host may reach it.

**Human approval.** The `confirm` callback, which the SDK asks before every call, receives the member tool, its input and the tab's URL. It has no view of what a click does. It asks a person for `javascript_exec` and `file_upload` everywhere. On sites where purchases, messages or accepting terms can happen, it also asks for clicks, `type`, `key` and `form_input`.

**Page output.** Titles, URLs, file names and downloaded files are all untrusted. We never execute them, store them as trusted or forward them unchecked. URLs reach the model and `confirm` unredacted, including any credentials and `data:` bodies.